**Why does our Azure link to Anthropic seem narrower than what the AWS team got? Did we set it up wrong?**

A narrower reach is expected on Azure. Linked cloud accounts, which prove to Anthropic that you administer a cloud account so approved programs can apply there, are available on AWS, Google Cloud, and Microsoft Azure. Of those three, only the Azure link covers a single platform: a linked subscription covers Claude in Microsoft Foundry.

The other two clouds cover two platforms each. Your AWS team's account link reaches Amazon Bedrock and Claude Platform on AWS. A Google Cloud project link reaches the Anthropic managed and Google managed forms of Claude Models on Google Cloud.